Step 7, "Hand off," is the routing step of the `demand-received` skill in the litigation-legal plugin of Anthropic's claude-for-legal repository. The skill triages an inbound demand letter for in-house litigation counsel. In Step 7 it directs Claude to send the triaged demand down one of four paths, based on the recommendation and the user's confirmation: create a matter through `/matter-intake`, counter-respond with an outbound demand through `/demand-intake`, link the demand to an existing matter, or leave it standalone.